`via` is an optional field in the input of a Claude Code `Interrupt` hook (v2.1.335 or later) that shows the channel an interrupt came through. It is `terminal` for an interrupt from the session's own terminal, and `client` for a request from an app or service, such as an Agent SDK program. Pressing `Esc` while Claude is responding gives the hook these event-specific values:

```json
{
  "hook_event_name": "Interrupt",
  "source": "user",
  "reason": "stop",
  "via": "terminal"
}
```